**Q: Blue means input and black means formula in spreadsheets built with Anthropic's comps-analysis skill, yes?**

Yes. The output checklist of the comps-analysis skill in Anthropic's financial-services repository verifies that visual formatting follows the convention "blue = input, black = formula" before a comparable company analysis is delivered. The same checklist requires that formulas reference cells rather than hardcoded values. A margin, for example, should be calculated from the cells holding its components, as in this ratio from the skill's formula reference:

```excel
=B7/C7                   // Simple ratio (Margin)
```

Under the convention, a formula like this appears in black, while typed input values appear in blue.